# The appendix of the S&P Global earnings preview report

The earnings-preview-beta skill belongs to the S&P Global partner-built plugin in the anthropics/financial-services repository. Its HTML report template, report-template.md, ends with a table titled "Appendix: Data Sources & Calculations". The report's claims are hyperlinked to rows of this table, and each row has four columns: Ref, Fact, Value, and Source & Derivation.

Rows are sorted under six group headings, in this order: Quarterly Financials, Valuation, Transcript Claims, Estimates & Consensus, News & Analyst Commentary, and Stock Performance.

Two of these groups show how differently a row can document its origin. A Transcript Claims row records something management said on an earnings call. Its Value cell reads N/A in the template's example, and its derivation cell holds the quoted excerpt, the quarter's earnings call transcript together with its `key_dev_id`, and the name and title of the speaker.

A Stock Performance row documents arithmetic instead. The year-to-date (YTD) return is the current price minus the Dec 31 close, divided by the Dec 31 close. The prices in the formula are links to other appendix rows, and the result is labeled S&P Capital IQ "(calculated from daily prices)".

Below the appendix sits the page footer. It repeats the warning "Analysis is AI-generated — please confirm all outputs", which also appears above the cover header and at the top of the appendix. A second footer line names the data providers and the report date in the form "Data: S&P Capital IQ, Kensho | [Month Day, Year]".